**Comparison: the four tool groups in Shop by Razorpay**

Shop by Razorpay, Razorpay's shopping listing on the Claude marketplace, provides 14 tools. Sorted by the part of shopping they address, they fall into four groups of different sizes.

| Group | Count | Tools |
|---|---|---|
| Product discovery | 2 | `search_products`, `get_product_details` |
| Cart | 5 | `add_to_cart`, `update_cart_item`, `remove_from_cart`, `view_cart`, `clear_cart` |
| Offers | 3 | `get_offers`, `apply_offer`, `remove_offer` |
| Checkout and orders | 4 | `get_address`, `create_checkout`, `complete_checkout`, `get_order_status` |

The cart group is the largest, with five of the 14 tools, and product discovery is the smallest, with two. Offers take three tools and checkout and orders take four, so the counts of 2, 5, 3 and 4 account for the whole set.

Some patterns in the names help with recall. Four tools start with `get_`, and they are spread over three groups: `get_product_details` belongs to discovery, `get_offers` to offers, and `get_address` and `get_order_status` to checkout and orders. Two tools start with `remove_`, namely `remove_from_cart` in the cart group and `remove_offer` in the offer group. All five cart tools contain the word "cart". Checkout appears in two separate tool names, `create_checkout` and `complete_checkout`.